**How skills and tools appear on a Bedrock session's agent**

A skill located by the path `/opt/company-skills` and a toolset whose default permission policy is `always_ask` both appear in the example session that the Claude API's beta Archive Session endpoint returns for Managed Agents on Amazon Bedrock. The toolset's default settings look like this:

```json
"default_config": {
  "enabled": true,
  "permission_policy": {
    "type": "always_ask"
  }
}
```

That block belongs to the `tools` entry whose type is `agent_toolset_20260401`. The `skills` entry, `{"type": "sandbox_path", "path": "/opt/company-skills"}`, has the type `sandbox_path`.